**My manager wants a guarantee that our Claude model won't vanish mid-contract. Does Anthropic commit to anything in writing?**

*I'd assumed only brand-new models get published dates.*

Every Claude model is covered. Anthropic publishes each model's lifecycle status and retirement commitment on the Model deprecations page of the Claude Platform docs, at https://platform.claude.com/docs/en/about-claude/model-deprecations. For the latest models, the commitments are earliest possible dates: Claude Opus 5.6 and Claude Sonnet 5.6 retire not sooner than December 21, 2027, Claude Fable 5.2 not sooner than November 9, 2027, and Claude Haiku 5.5 not sooner than October 7, 2027. Also keep in mind that a retired model may still be available on other cloud platforms. Claude Sonnet 4.5, for example, is retired except on Amazon Bedrock (bedrock-runtime).